**Carrying a review across pushes in Claude Approvals**

Under a Claude Approvals policy, `claude/code_review` can be billed for a review at each push. To let Approvals carry a classifier's previous review or answer forward, a rule in `.claude/approvals.yml` gives that classifier its own condition under the `reuse` key, as in `claude/code_review: "claude/diff <= same_intent"`, where `claude/diff` rates how much changed. The rule has to be enforced, meaning its mode is `enforce` and not `observe`. The setting doesn't cover every case, since certain pushes may trigger a fresh review that is billed.